**Why Zoom SDK callbacks on Windows get queued and never run**

Callbacks that sit in a queue and never fire are what a developer gets from the Zoom Meeting SDK for Windows if the program has no message loop. The SDK hands its callbacks over through the Windows message pump, so the loop cannot be skipped. This explanation comes from zoom-meeting-sdk-windows, a skill of the partner-built Zoom plugin in Anthropic's knowledge-work-plugins repository, which lists it first among its critical discoveries under the heading "Windows Message Loop is MANDATORY".